Can a platform on Claude Platform swap in a fresh user profile for an Enterprise Frontier Safeguards (EFS) customer that it continues to serve? The expected practice is to leave the existing profile as it is for as long as the customer is served. When a replacement turns out to be necessary, the platform may make it only inside the bound known as the limit on changes.